To see only certain kinds of events in a tenant's activity feed, such as changes to organization settings, a Claude Compliance API caller names the wanted types in the request. Setting changes at the organization level carry type names prefixed with `org_`, for example `org_data_residency_updated`. The parameter that accepts these names is `activity_types[]`, an optional array on `GET /v1/compliance/activities`. It cannot be used alongside `exclude_activity_types[]` in the same request.

```http
GET /v1/compliance/activities?activity_types[]=org_data_residency_updated
```